No action is needed from one group of verifiers when Access Transparency log checkpoints gain an ML-DSA-65 signature on February 5, 2027. Their tool takes no keys from the Compliance API at any point. It validates whichever signatures come from keys that were built into its release, so the added signature line asks nothing of the operator. The tool with this behavior is `axt-verify`, used with the beta transparency log.